**We run self-hosted Claude Managed Agents on Docker Compose. How do I tell which container belongs to a session so I can kill it?**

Filter on the `cma-server.session` label, whose value is the session ID. This command looks up the matching container and kills it; replace the ID with your own:

```bash
docker kill $(docker ps -q \
  --filter label=cma-server.session=sesn_local_011CZkZAtmR3yMPDzynEDxu7)
```

Pause the session's own agent before running it, or a new sandbox can repeat the tool call. An empty match means you should recheck the ID and the Docker host.

That command is for Docker Compose deployments. Teams that run their own workers stop the container or VM where the session's tools execute instead.